Amara, a recruiter who posts about hiring trends, can't decide how hard to push in a Twitter thread on four-day work weeks. One draft offends nobody and says little, while a bolder one might start arguments. Writing each angle by hand just to compare them would take her the morning.

Claude on Claude.ai can generate several strategic variations of the same piece of content. The versions are distinct from one another and can range from consensus-building to thought-provoking, which lets her test different approaches and choose the one that fits her goals. With the thread already in the conversation, she asks:

```
This thread needs to be more thought-provoking. Give me three versions: safe, debatable, and contrarian.
```

Amara then reads the three next to each other and picks the stance she wants to publish under her name.